**I already have an account in my own product under my Claude email. Does that spoil the sign-up test?**

**Answer:** It defeats the purpose. Testing sign-up from your connector (the **Continue with Claude** dialog box, in beta under Signing in with Claude) is meant to create a new account in your product. For that, your product must hold no account with the test Claude account's email address. The browser you use also must not be logged in to your product.

When the run on the claude.ai test page is finished, undo what it left behind in three steps: remove the connector from Claude, delete the account that the test created in your product, and log out.